**Q: Linked billing: where do I say who gets charged? Account setting or request field?**

Request field. In the Linked billing beta that launched on November 17, 2026 (beta header `user-profiles-billing-2026-10-01`), the order was as follows. First, the customer linked their own Claude organization to your app. After that, your code set `billing_policy` on each request to choose who pays for it. The field applied to calls to `/v1/messages` and to `/v1/chat/completions`.

Because the choice was made per request, two calls for the same linked customer could be billed to different parties. Linked billing worked for customers whose organization pays Anthropic directly for API usage.